An enterprise chatbot running on Claude can be told directly what to always do, how to act under uncertainty, and what never to do. Anthropic's example bot for AcmeTechCo receives the lines "Always reference AcmeTechCo standards or industry best practices", "If unsure, ask for clarification before proceeding", and "Never disclose confidential AcmeTechCo information." In that role prompt, which defines a persona named AcmeBot, these instructions appear as the rules for interaction.